People reviewing incident diagnoses can stop cross-examining them, and an early sign of that is action being taken with no verification step on record. Counting how often this happens, as a share of diagnoses, gives a number that can be reported each week. Anthropic's On-Call Kit includes that number in the On-call health part of the weekly handoff that Claude writes under the `handoff` skill, which names it the rubber-stamp fraction.